Every suggested operation in Mei's chat prototype looks identical, so a delete button is hard to tell from a routine one. As the team's designer, she wants color to carry that difference and a sensible look when nothing is specified.

In the Actions Specification (v2) of the Claude Agent SDK email-agent demo, the `ActionButton` component picks its color from the `style` of the action, the one-click operation it displays. A `primary` action is blue, a `secondary` action is gray, and a `danger` action is red. With no style set, the button falls back to `primary`:

```typescript
const styleClass = {
  primary: "bg-blue-600 hover:bg-blue-700 text-white",
  secondary: "bg-gray-200 hover:bg-gray-300 text-gray-800",
  danger: "bg-red-600 hover:bg-red-700 text-white"
}[action.style || "primary"];
```

A delete action that omits `style` would therefore show up blue.